Seeing `pause_turn` in the `stop_reason` field of a Claude Messages API response means a server-tool loop has reached its iteration limit. The way forward is to send the assistant content from that response back to the API, which lets Claude continue. This differs from `tool_use`, where the application runs a tool and returns a result. The standard step doesn't apply when the request enables Resumable Messages (beta), since that feature has its own steps for `pause_turn`.